`tasks/update` and `tasks/cancel` are eventually consistent in SEP-2663, the Model Context Protocol (MCP) Tasks Extension proposal created 2026-04-27, whereas creating a task is strongly consistent. The first method writes to a task and the second signals cancellation. Looser consistency is workable for both because what the client does next is not contingent on their results: it can go on polling with `tasks/get` in either case. The SEP has reached Final status and stands as a historical record, so the current specification takes precedence.